**`outputStyle` values in the Claude Cookbook chief of staff agent**

`outputStyle` is the JSON key, passed through `settings` in the Python Claude Agent SDK's `ClaudeAgentOptions`, that the chief of staff agent uses to switch audiences. The value `executive` selects the executive style, while `technical` selects a detailed, implementation-focused style. All other options remain identical across the two runs.

```python
executive = ClaudeAgentOptions(
    model="claude-opus-5-5",
    cwd="chief_of_staff_agent",
    settings='{"outputStyle": "executive"}',
    setting_sources=["project"],
)
technical = ClaudeAgentOptions(
    model="claude-opus-5-5",
    cwd="chief_of_staff_agent",
    settings='{"outputStyle": "technical"}',
    setting_sources=["project"],
)
```